**What Claude's GitHub integration retrieves**

The GitHub integration in the Claude apps reads three things from a repository that you add to a chat or a project: file names, file contents, and branch content. Claude uses this material as context when it answers development questions about your code. The integration is available on every plan, including Free, and it works with public repositories and with private repositories you grant access to. Commit history, pull requests, issues, and repository metadata fall outside what it retrieves.